**Questions and answers: joining a meeting with Zoom Component View**

These answers follow the Component View skill in the partner-built Zoom plugin for Claude, found in the anthropics/knowledge-work-plugins repository. Component View is the Promise-based, embeddable mode of the Zoom Meeting SDK for Web, and `client` is its instance from `ZoomMtgEmbedded.createClient()`.

*How is a failed join detected?* The call `await client.join()` goes inside a try/catch block. On the caught error, `error.reason` holds the error code and `error.message` holds the description.

*Which codes does the skill handle?* It switches on three values and falls back to logging `error.message`:

```javascript
try {
  await client.join({
    // ... options
  });
} catch (error) {
  switch (error.reason) {
    case 'WRONG_MEETING_PASSWORD':
      console.error('Incorrect password');
      break;
    case 'MEETING_NOT_START':
      console.error('Meeting has not started');
      break;
    case 'INVALID_PARAMETERS':
      console.error('Invalid join parameters');
      break;
    default:
      console.error('Join failed:', error.message);
  }
}
```

`WRONG_MEETING_PASSWORD` means the password is incorrect, `MEETING_NOT_START` means the meeting has not started, and `INVALID_PARAMETERS` means the join parameters are invalid.

*What is the password parameter called?* In Component View it is `password`, entirely lowercase. Client View, the SDK's full-page mode, names the parameter `passWord` with a capital W, so the spelling depends on which view the code targets.

*How does an app follow the connection?* It listens for the `connection-change` event, whose payload has a `state` field. The skill's React example updates a joined flag through the state setter `setIsJoined`, turning it true on `'Connected'` and false on `'Closed'`:

```tsx
if (payload.state === 'Connected') {
  setIsJoined(true);
} else if (payload.state === 'Closed') {
  setIsJoined(false);
}
```